**New to the Compliance API here. How can I tell when someone adds an MCP server to our organization?**

Look for the activity type `mcp_server_created` in the feed returned by `GET /v1/compliance/activities`. Its object is called `McpServerCreated`, and it records that an MCP (Model Context Protocol) server was added to the organization. Two fields identify the server: `mcp_server_id` holds its tagged ID, and `mcp_server_name` holds its display name. The `actor` field covers who performed the action. To fetch only these activities, filter by type:

```
GET /v1/compliance/activities?activity_types[]=mcp_server_created
```

The results are paginated, so keep paging until `has_more` is `false`.